Legacy Zero Data Retention (ZDR) and a Business Associate Agreement (BAA) with Anthropic, held together by an organization that already has access to Enterprise Frontier Safeguards (EFS), add a checkbox in the Claude Console. The checkbox concerns protected health information and is required. On Claude Models on Google Cloud (Anthropic managed), where EFS is in beta, it shows up each time the organization turns on EFS for a workspace.